**Q: I assumed a differentiated science plan from the k12-lesson-differentiation skill would have a separate learning objective for each group. Is that how it works?**

No. The science teacher plan template in Anthropic's `k12-lesson-differentiation` skill calls for a single Learning Objective, written as one statement that covers all tiers (below, at and above). The wording has a set form only when use of the OpenSciEd curriculum is confirmed. In that case the objective follows this pattern: "Students will figure out [DCI element] by using [SEP] to make sense of [phenomenon]." DCI means Disciplinary Core Idea, SEP means Science and Engineering Practice, and the phenomenon is the anchoring phenomenon of the lesson.